# Two Failures Compared: Signature Errors and Failed Joins in the Zoom Meeting SDK for iOS

The Meeting SDK iOS preflight runbook, part of the partner-built Zoom plugin for Claude, treats a signature error and a failed join as separate symptoms with separate causes. Reading them against its list of required credentials shows what to inspect in each case.

An integration needs Meeting SDK app credentials (Client ID/Secret), a backend-generated Meeting SDK signature/JWT, and the meeting identifiers, which are `meetingNumber` and the password. Host start flows add a ZAK when needed.

| | Signature failure | Join failure |
|---|---|---|
| Symptom | 401 or signature errors | The UI loads but cannot join |
| Causes named in the decision tree | Backend signature claims, time skew, or an app credentials mismatch | Wrong role, ZAK or password field, or invalid meeting data |
| Related credentials | Client ID/Secret and the signature/JWT | `meetingNumber`, password and ZAK |

A 401 thus directs attention to the backend's signature, to clock differences and to the app's own credentials. A loaded interface that never enters the meeting directs attention to the role and to the values that describe the meeting.

The runbook's quick probes test the stages one at a time. The first confirms that init/auth succeeds before a join or start is attempted. The second confirms that the join/start flow completes once on the target platform without stale state. The third goes beyond entry to the meeting and checks that the core media controls (audio, video, share) respond to expected events.